**Could someone show me Python that prints how much each person in our Claude Enterprise org has spent this month against their cap?**

Use the effective limits listing in the Spend Limits API, found under the Python SDK's beta namespace. Put an Enterprise Admin API key with the `read:spend_limits` scope in `ANTHROPIC_API_KEY`, then run:

```python
import anthropic

client = anthropic.Anthropic()

effective_limits = client.beta.organization.spend_limits.effective.list(limit=20)

for effective_limit in effective_limits:
    scope = effective_limit.scope
    if scope.type == "user":
        amount = effective_limit.amount or "unlimited"
        print(f"{scope.user_id}: {effective_limit.period_to_date_spend} of {amount}")
```

The `scope.type` check comes before reading `scope.user_id`. A null `amount` on an effective row means the member has no limit, hence the `"unlimited"` fallback. Both money values are strings in minor currency units, so `"50000"` is $500.00 in USD. Here `limit=20` is the page size, and the loop still covers every member.